A code reviewer has resolved nearly every conversation on a pull request and wants the project's status page to show how many are truly still open, not how many comments exist.

The project-artifact skill in anthropics/claude-plugins-official, which builds status pages from Claude Code, says unresolved review threads must be counted through GitHub's GraphQL API only. According to the skill, the REST API miscounts them, because resolved threads still carry top-level comments. The method is to read this field path:

```
repository.pullRequest.reviewThreads(first:100){nodes{isResolved}}
```

and count the nodes where the value is `isResolved: false`. That count is the number of unresolved threads for the PR, so the conversations the reviewer has already resolved are left out of it.